**What does Reclaim.ai actually do once it's added to Claude?**

Reclaim.ai appears in the Claude marketplace under the tagline "Advanced scheduling for personal and work calendars." According to its listing, it brings intelligent time management directly into Claude, and its purpose is to help users plan, protect and optimize their schedule. The tagline covers both sides of a person's calendar, the personal one and the work one. In practice that means scheduling work happens inside the conversation with Claude, through a set of tools that Reclaim.ai provides, such as get_schedule and find_open_time. These descriptions are the listing's own account of the product.